A core facility analyst supports two groups. One studies where cells sit within tissue, and the other brings multiome data. She needs to know which extra packages each project calls for. The environment reference in the scvi-tools skill of Anthropic's Bio-Research plugin gives a separate installation option for each.

For spatial analysis support, it creates a Python 3.10 Conda environment named `scvi-spatial` and installs squidpy alongside scvi-tools and scanpy:

```bash
conda create -n scvi-spatial python=3.10
conda activate scvi-spatial

pip install scvi-tools scanpy squidpy
```

For multiome work, it adds MuData support by installing the mudata and muon packages together with scvi-tools:

```bash
pip install scvi-tools mudata muon
```

So the tissue group's addition is squidpy, and the multiome group's additions are mudata and muon.